**Code review: generating an invoice PDF with an Agent Skill**

A teammate submitted this Python SDK code, which asks `claude-opus-5-6` for a PDF using Anthropic's pre-built `pdf` Agent Skill in the Claude Messages API. An Agent Skill extends Claude with expertise for a task such as document creation.

```python
response = client.messages.create(
    model="claude-opus-5-6",
    max_tokens=16000,
    container={
        "skills": [{"type": "anthropic", "skill_id": "pdf", "version": "latest"}]
    },
    messages=[{"role": "user", "content": "Generate a PDF invoice template"}],
    tools=[{"type": "code_execution_20250825", "name": "code_execution"}],
)

for block in response.content:
    if block.type == "bash_code_execution_tool_result":
        if block.content.type == "bash_code_execution_result":
            for output in block.content.content:
                file_id = output.file_id

file_content = client.files.download(file_id=file_id)
```

**Tool version: acceptable.** One reviewer asked whether `code_execution_20260521` is mandatory. It isn't. Skills work with any current code execution tool version, `code_execution_20250825` included, provided `type` carries that version's value.

**Block parsing: correct.** The Skill's code runs through the code execution tool's Bash sub-tool, which is why the files arrive as `bash_code_execution_output` items within the `bash_code_execution_tool_result` block.

**Download: needs two changes.** First, `file_id` is never assigned if the loop matches nothing. Set `file_id = None` above the loop and guard the call. Second, the downloaded content is never saved. With `output_path` set to the destination path, the ending becomes:

```python
if file_id:
    file_content = client.files.download(file_id=file_id)
    file_content.write_to_file(output_path)
```

**Reuse: possible.** The request shape is shared across the pre-built Skills. Swapping `skill_id` to `"xlsx"` and rewriting the prompt yields a spreadsheet such as a quarterly sales tracker, and `"docx"` yields a Word document such as a 2-page report. The code execution tool stays in `tools` in each case.